A platform's own requests don't belong in the workspace where Enterprise Frontier Safeguards (EFS) is turned on for its customers, and customer requests sent there should carry an approved user profile ID. Both points are worth checking when Anthropic refuses a request in that workspace with a 400 status. The approval errors that they can explain are `storage_not_approved`, `human_review_exemption_not_approved` and `access_transparency_not_approved`.